**Our CI updates the agent, reads it back, and asserts that each MCP tool entry is present. Is that a sufficient test?**

That test can pass while the entry does nothing. In Claude Managed Agents on Amazon Bedrock (beta), an MCP toolset's `configs` (C#, Go: `Configs`) entry whose name matches no tool raises no error and still shows when you read the agent back. Meanwhile the tool you were aiming at follows the toolset's `default_config` (Java, PHP: `defaultConfig`; C#, Go: `DefaultConfig`).

A meaningful check compares each entry's name with the AgentCore Gateway's tool list, which is where the names must come from. They take the form `<target>___<tool>`, with three underscores, for example `tickets___search_tickets`.